The allowlist of the Legal Builder Hub plugin, from Anthropic's claude-for-legal GitHub repository, can be edited in two places. One is `references/allowlist-default.yaml` in the repo. The other is the per-install file:

```
~/.claude/plugins/config/claude-for-legal/legal-builder-hub/allowlist.yaml
```

Editing either lets a user add or remove registries of community skills, or switch between restrictive mode, which refuses anything off-list, and permissive mode, which warns about it. Registries can also be added with the command `/legal-builder-hub:registry-browser`.